Rule 4 of the tenant-scope rules in Anthropic's Small Business plugin says that anything from a mismatched store is "discarded, not summarised." A mismatched store is a connected document store, such as a Google Drive, whose account does not match the owner's business context. If a read already took place before the mismatch was noticed, Claude is told to do three things: say so, drop the material from the working set, and carry none of it into a deliverable.